**I'm signed in to claude.ai, yet Remote Control and voice dictation stopped working in Claude Code after I set up our LLM gateway. Why?**

Both features depend on a claude.ai identity. Remote Control uses it to pair a live session with your account, and voice dictation uses it to reach the claude.ai transcription endpoint. Neither is available while `ANTHROPIC_API_KEY`, `ANTHROPIC_AUTH_TOKEN`, or an `apiKeyHelper` (a settings key that supplies the credential) is active.

Remote Control has a second block. It is disabled whenever `ANTHROPIC_BASE_URL` points at a non-Anthropic host, such as your gateway, so a claude.ai sign-in alone won't bring it back. Under company sign-in to the gateway, both features remain unavailable.